Atlassian Data Center, the self-hosted form of Atlassian, can't be connected through the Claude Tag **Jira & Confluence** entry. Data Center authenticates with a personal access token sent as a Bearer header, so it is added as a custom connector instead. Choose the **Bearer** credential type and enter the instance's hostname under **Allowed websites**. In an Anthropic-hosted environment, the instance also has to be reachable from the public internet.